**Porting guide: moving a link-heavy system prompt to Claude's web fetch tool**

Suppose a recipe assistant keeps its reference links in the system prompt, pulls more links from an MCP server through the MCP connector, and uses one feed URL with an API key in the query string. Before you add the web fetch tool to its Messages API requests, rework each group.

**Links in the system prompt.** The tool will not fetch a URL that appears only there. Repeat each one in a user message.

**Links from the MCP connector.** Results of server-side tools other than web search and web fetch are not an allowed source of URLs. That covers the MCP connector, code execution and tool search. A URL that appears only in Claude's own output does not qualify either.

**The link with a key.** A second check applies to URLs that appear to contain a credential, such as an API key or password. The tool refuses them with `url_not_allowed` unless the credential appears in the system prompt or in the text of a user message. Here the system prompt does count, although it does not count for the URL itself. A credential seen only in a tool result is not treated as provided. Including the full URL in a user message makes it fetchable.

**After the port.** Read `url_not_allowed` carefully, because credentials are only one cause. The code also covers domain filtering rules, including your organization's settings, and other Anthropic-side restrictions such as private addresses and `robots.txt`. It is distinct from `url_not_accessible`, which reports that fetching the content failed with an HTTP error.